While tuning a spreadsheet-auditing agent, a developer plans to try a tiny limit of 500 tokens on the planning model, then a huge one, and also assumes three consultations in one request would split a single allowance. The agent uses the advisor tool (beta, type `advisor_20260301`) on the Claude Messages API, in which an executor model consults a stronger advisor model.

Three rules govern `max_tokens` on the advisor tool definition. The lowest permitted value is 1024, so 500 is too small. A value larger than the advisor model's own output cap produces a 400 error. And the cap is applied separately to every advisor call; calls within one request do not draw from a shared pool. With `max_tokens` at 2048, each of those three consultations gets its own 2048 tokens, covering thinking plus text.